Before the 2026 summer season, the developer of a sailing app reviewed which models it called. Short harbor briefings came from `claude-sonnet-4-20250514`, and multi-day passage plans came from `claude-opus-4-20250514`. She wondered whether either could be left alone until autumn.

Neither could. On April 14, 2026, Anthropic announced the deprecation of both Claude Sonnet 4 and Claude Opus 4, with retirement on the Claude API scheduled for the same day, June 15, 2026. Each model had its own recommended replacement:

- Claude Sonnet 4 (`claude-sonnet-4-20250514`) users were pointed to Claude Sonnet 4.6.
- Claude Opus 4 (`claude-opus-4-20250514`) users were pointed to Claude Opus 4.8.

The version numbers of the two targets differ, which is easy to miss. Her plan became moving the harbor briefings to Claude Sonnet 4.6 and the passage plans to Claude Opus 4.8, both ahead of June 15.